Your choice of client determines how Claude API spans join your application's traces. A plain HTTP client needs the active span's trace context copied into its request headers. The Anthropic SDK needs SDK tracing set up and a call made within one of your spans, which yields your span, then the SDK's, then the API's, nested in that order. They display as one trace when they share an observability platform. This Python example sends a message to an existing Managed Agents `session` through `client.beta.sessions.events.send`:

```python
from opentelemetry import trace

tracer = trace.get_tracer("my-service")

with tracer.start_as_current_span("summarize_issues"):
    client.beta.sessions.events.send(
        session.id,
        events=[
            {
                "type": "user.message",
                "content": [{"type": "text", "text": "Summarize the open issues"}],
            },
        ],
    )
```